You trimmed the list of strict tools, and the Claude API still answers `Schema is too complex for compilation.` Look next at the shape of the schema. Objects buried several levels deep, each with optional fields, add up to more complexity, and a flatter layout helps where the data allows it. After that, think about handing groups of strict tools (`strict: true`) to different requests or to subagents. If the request uses Claude 5.5 or an earlier model, cut optional parameters as well. These are the later complexity strategies for Claude structured outputs.